# Runbook: gradual rollout of Claude Fable 5.2 with Claude Opus 4.8 as the retry model

This runbook suits a tool-using assistant on the Messages API that shifts traffic to `claude-fable-5-2` while still retrying failed calls on `claude-opus-4-8`.

**Step 1. Decide on fast mode.** Fast mode is requested with `speed: "fast"` and has its own prices. It is opt-in on Claude Fable 5.2, so requests lacking the setting need no work. Where a request template does contain it, Claude Fable 5.2 can run the request in fast mode and charge fast mode prices. Delete `speed` unless you want that. On the Claude API, keep it only if the fast mode availability list includes the model, and re-baseline cost.

**Step 2. Strip `speed` from retries.** Claude Opus 4.8 has no fast mode and rejects `speed: "fast"` with an error. A retry copied from the original request must drop the field.

```python
retry = dict(request)
retry["model"] = "claude-opus-4-8"
retry.pop("speed", None)
```

**Step 3. Resize output limits.** Requests that omitted `thinking` ran without it on Claude Opus 4.8 and think adaptively on Claude Fable 5.2. Those thinking tokens count as output tokens on the bill and draw on the same `max_tokens` as the visible reply. Review the limit, and lower `effort` on routes that should think less. Pick levels from a fresh sweep on your own evals.

**Step 4. Move conversations already in progress.** Claude Fable 5.2 reads thinking blocks that Claude Opus 4.8 produced in earlier turns, so switching a conversation forward preserves that reasoning.

**Step 5. Check the tool loop.** Whenever tool results go back to Claude Fable 5.2, the `thinking` blocks go with them exactly as received, and empty blocks are not filtered out.